**Q: What does the report from the data plugin's `/explore-data` command look like?**

The `/explore-data` skill, in the data analyst plugin of Anthropic's knowledge-work-plugins repository, specifies a report headed "Data Profile: [table_name]" with four parts. Overview gives the row count, the column count broken down by type, and the date range. Column Details is a summary table. Data Quality Issues lists flagged issues with their severity, and Recommended Explorations is a numbered list of suggested follow-up analyses. This is the skill's format, with its sample figures:

```
## Data Profile: [table_name]

### Overview
- Rows: 2,340,891
- Columns: 23 (8 dimensions, 6 metrics, 4 dates, 5 IDs)
- Date range: 2021-03-15 to 2024-01-22

### Column Details
[summary table]

### Data Quality Issues
[flagged issues with severity]

### Recommended Explorations
[numbered list of suggested follow-up analyses]
```